**Decision Guide: Does the Netlify Plugin for Claude Fit the Task?**

The questions below match common needs against what the Claude marketplace listing for the Netlify plugin says it offers.

*Is the website on Netlify, or meant to be?* The plugin is described as a way to create, deploy, manage and secure websites on Netlify, so that platform is its subject.

*Does the work involve secrets, access, or forms?* The listing names these directly. It says a user can control all aspects of a site, from creating secrets to enforcing access controls to aggregating form submissions. A site owner who wants to gather the submissions from a site's forms, or to enforce who has access, is working within the examples the listing gives.

*Which tools come with it?* There are six: `netlify-coding-rules`, `netlify-user-services`, `netlify-deploy-services`, `netlify-team-services`, `netlify-project-services` and `netlify-extension-services`.

*Is the task outside the three named examples?* The listing treats secrets, access controls and form submissions as samples of a wider scope, since its claim is control over "all aspects of your site."

When the answers point toward the plugin, its page at claude.com/marketplace/plugins/netlify shows an "Add to Claude" option.